To install a mod from anthropics/claude-code-playground, as an alternative to loading it for one session, register the repository's `claude-code/mods` folder as a local marketplace. Run this from that folder in a clone:

```bash
claude plugin marketplace add ./
```

Plugins in it are then addressed as `name@claude-code-playground-mods`, so the context-window forecast is installed with:

```bash
claude plugin install token-weather@claude-code-playground-mods --scope user
```

The plugin that command installs is Token Weather, which runs in a terminal on Claude Code 2.1.287 or later.